`^RETIRED-PART` matched perfectly in unit tests. In production at an appliance repair network, the pattern skips some slow inventory lookups, and discontinued part lists reach Claude anyway.

The pattern runs in an AI security server for Inference hooks, the Claude Enterprise-only feature that asks an organization's endpoint for allow or deny verdicts. The API can add short text for Claude to the transcript. Examples are a header in a result and a prefix on each line of late output from async tools, which answer a call at once and send the output after the conversation has moved on. A rule anchored to the start of a line, or one spanning several lines, can miss that output. Matching inside a line is the safer form where possible:

```python
hit = any("RETIRED-PART" in line for line in block["content"].splitlines())
```

This Python check works whether or not a prefix comes first.